**Q: After my Java code starts a Claude Managed Agents session, I'd love to log a link so a teammate can open its trace. What's the URL, and does it matter that our API key isn't in the Default workspace?**

The trace URL is `https://platform.claude.com/workspaces/default/agents/sessions/` with the session ID appended. With the `session` object returned by `client.beta().sessions().create(...)`, you can print it like this:

```java
System.out.println("Trace: https://platform.claude.com/workspaces/default/agents/sessions/" + session.id());
```

Your workspace does matter. The `default` segment is correct when the API key belongs to the Default workspace. Since your key lives in another one, replace `default` with your workspace ID. Everything else in the address stays the same, including the `/agents/sessions/` part and the session ID at the end.